An allow or block rule in a Claude Tag bundle, called a domain entry, can be made narrower or wider by host, HTTP method, port and path. Limiting it to documentation pages takes a regular expression such as `^/docs/` in `path_patterns`. HTTP methods go in `methods`, and port numbers go in `ports`. Covering the subdomains of a site takes `*.example.com` in `hosts`, the one field that neither kind of entry can omit. All four fields sit in the entry's `match` object in the Claude Tag API, which Claude Enterprise organizations can use in beta.